**Decision Guide: From Symptom to Cause in Zoom Contact Center on Android**

The Zoom plugin in Anthropic's knowledge-work-plugins repository includes a Contact Center Android preflight runbook, and two of its late checks work as a pair. Quick probes are small tests that show whether the integration behaves as expected. The fast decision tree then links a failure symptom to the place worth inspecting.

**Run the three probes first**

- Confirm that the engagement context/status APIs return valid values.
- Confirm that the start/end flow works once, end-to-end, for the target channel.
- Confirm that listener callbacks fire on switch/end events without stale state.

**Then choose the branch that matches the symptom**

*Does the Contact Center UI fail to open?* The runbook points to an invalid `entryId` or `apiKey`, the two credentials it lists for Contact Center use cases. The other candidate is a missing init/listener sequence, so review whether initialization and listener registration took place.

*Are events missing?* Look at the listener. The runbook names two possibilities: it was registered too late, or it detached unexpectedly.

*Does rejoining or resuming fail?* The runbook attributes this to a mismatch in one of two areas, the lifecycle callbacks or the deep-link/scheme configuration.

| Symptom | Where the runbook points |
|---|---|
| UI does not open | Invalid `entryId`/`apiKey`, or missing init/listener sequence |
| Events missing | Listener registered too late or detached unexpectedly |
| Rejoin/resume fails | Lifecycle callbacks or deep-link/scheme config mismatch |